`BetaManagedAgentsAgentToolset20260401Params` is the PHP SDK class for the agent toolset in Claude Managed Agents (beta namespace). An instance built with `::with(defaultConfig: ..., configs: [...])` goes into the agent's `tools` array, and `configs` carries settings for individual tools. This class, the tool config classes and the policy classes all belong to `Anthropic\Beta\Agents`. The code assumes PHP SDK 1.0.0+.

```php
use Anthropic\Beta\Agents\BetaManagedAgentsAgentToolset20260401Params;
use Anthropic\Beta\Agents\BetaManagedAgentsAgentToolsetDefaultConfigParams;
use Anthropic\Beta\Agents\BetaManagedAgentsAutoPolicy;
use Anthropic\Beta\Agents\BetaManagedAgentsWebFetchToolConfigParams;
use Anthropic\Beta\Agents\BetaManagedAgentsWebSearchToolConfigParams;

$tools = [
    BetaManagedAgentsAgentToolset20260401Params::with(
        defaultConfig: BetaManagedAgentsAgentToolsetDefaultConfigParams::with(
            permissionPolicy: BetaManagedAgentsAutoPolicy::with(),
        ),
        configs: [
            BetaManagedAgentsWebFetchToolConfigParams::with(enabled: false),
            BetaManagedAgentsWebSearchToolConfigParams::with(enabled: false),
        ],
    ),
];
```